**What does the create call for the Message Batches API look like in Claude's Go SDK, and what comes back from it?**

Call `client.Messages.Batches.New` with an `anthropic.MessageBatchNewParams`. Its `Requests` slice holds one entry per request, each with a `CustomID` (your label for matching results later) and `Params`:

```go
batch, err := client.Messages.Batches.New(ctx, anthropic.MessageBatchNewParams{
    Requests: []anthropic.MessageBatchNewParamsRequest{
        {
            CustomID: "request-1",
            Params: anthropic.MessageBatchNewParamsRequestParams{
                Model:     "claude-opus-5-6",
                MaxTokens: 16000,
                Messages: []anthropic.MessageParam{
                    anthropic.NewUserMessage(anthropic.NewTextBlock("Explain how tides form")),
                },
            },
        },
    },
})
if err != nil {
    log.Fatal(err)
}
fmt.Println(batch.ID, batch.ProcessingStatus)
```

The return values are a batch and an error. The batch carries `ID` and `ProcessingStatus`. Processing is asynchronous, so keep the `ID` for polling and for fetching results afterward.